A PHP developer moving a grant-proposal reviewer from Claude Sonnet 4.6 to Claude Sonnet 5.6 drafts a lookup table: small old reasoning allowances become `low`, large ones become `high`. It seems like a tidy way to preserve behavior.

The table should be discarded. The old numbers are `budget_tokens` values from extended thinking, where the developer sets a thinking budget, and a budget should not be converted into an effort level.

With adaptive thinking (`thinking: {type: "adaptive"}`), Claude determines how much to reason, and the depth control is `output_config.effort`. Its name is `outputConfig.effort` in PHP and Java and `OutputConfig.Effort` in C# and Go. The developer starts from Anthropic's recommended effort levels, runs a set of sample proposals at more than one level, and compares the results on the project's own evaluations. Effort guides depth without guaranteeing a token count.